Knitters using a pattern-writing app alternate between drafting a design and resizing it. The developer keeps two function lists, one for each activity, and sends whichever applies. Each switch discards everything the Claude API had cached for the chat.

Tool definitions render at position 0 of the prompt, and prompt caching is a prefix match, so replacing the tool set invalidates the whole cache. Modes should be expressed another way while a single list stays constant. One option gives Claude a tool that records the mode transition. The other passes the mode as message content, which lands after the cached history:

```json
{"role": "user", "content": "Mode: resizing. Grade this sweater to five sizes."}
```

With either option the tools need deterministic serialization, sorted by name, as in this Python line:

```python
tools = sorted(tools, key=lambda t: t["name"])
```